**Q: What do I install to get Zoom's prebuilt video UI into my project, and will it work with my React version?**

A: The Zoom plugin's `ui-toolkit/web` skill installs the Zoom Video SDK UI Toolkit with two commands, the second adding `@types/jsrsasign` as a dev dependency:

```bash
npm install @zoom/videosdk-zoom-ui-toolkit jsrsasign
npm install -D @types/jsrsasign
```

On React, the answer depends on the toolkit release you have. The skill notes that React support varies with the UI Toolkit version, so check the peer dependencies of the installed package. It adds that React 18 is commonly required, which is a typical case and not a guarantee for every version.